**Q: Claude Opus 4.6 has always run our `speed: "fast"` requests at standard speed, so the flag is harmless, isn't it? I wasn't going to touch it for Claude Opus 5.6.**

A: It stops being harmless after the upgrade. Claude Opus 4.6 can accept `speed: "fast"` and run at standard speed, which is why the setting lingers in old code. Claude Opus 5.6 treats it as a fast mode request: where the model has fast mode, those requests are billed at premium prices, and where fast mode isn't available, they return an error.

To stay at standard speed, remove `speed` from your Messages API requests, plus the `fast-mode-2026-02-01` beta header if you send it. In Claude Managed Agents, remove `speed` from the agent's `model` object.